However many customers a platform's customer serves Claude to, the platform counts them collectively as a single customer without Enterprise Frontier Safeguards (EFS) and routes their requests via the workspace without EFS. The customer's internal requests take a different route, a workspace where EFS is on, under an identity onboarded for nothing but internal use. Keeping the streams apart takes two user profiles, plus a record of the purpose each one serves.